Because an attorney reviews and adopts the draft, the decisions inside an AI usage policy have to stay visible. Thresholds, named tools, disclosure triggers and enforcement consequences are therefore each tagged `[review]`, as is any other choice point, and open questions carrying the same tag sit at the foot of each section Claude drafts. This flagging rule comes from policy-starter, a skill in the ai-governance-legal plugin of Anthropic's claude-for-legal repository.